When a team standardizes how its services ask Claude for schema-conforming JSON, it helps to know which parameter name belongs to the API and which belongs to SDK helpers. The canonical, API-level one is `format` nested inside `output_config`, written `output_config.format`. The shorter top-level spelling is accepted only by some SDK methods, such as `.parse()`, as a convenience; that one is `output_format`. Both request JSON outputs, part of Claude's structured outputs.